**Members and values that `managedMcpServers` rejects in Claude Code**

`managedMcpServers` entries, which describe the remote MCP servers an administrator provides to Claude Code users (v2.1.259 or later), may not include a `command`, `args`, `env`, or `headersHelper` member. No value in an entry may contain a `${VAR}` reference either. Claude Code does not expand environment variables in these entries, so every value has to be written literally. An entry that breaks either rule is dropped with a notice in `/status`.